Duplicate inquiries can arise in two ways when a plant is quoting: a customer sends a revised request for quote, or a customer replies to the questions asked about the first one. One mechanism covers both cases. The revision is detected and linked to the earlier RFQ, and the answers revise the existing inquiry instead of opening another. Anthropic's Claude for Manufacturing plugin gives Claude this instruction in its `customer-inquiry-intake` skill.